An AWS account number need not be written into a workflow file, because the AWS CLI can return it while the job runs:

```bash
AWS_ACCOUNT_ID=$(aws sts get-caller-identity --query Account --output text)
```

LEARNINGS.md in Anthropic's archived riv2025-long-horizon-coding-agent-demo recommends this as one option for removing the literal account number from `agent-builder.yml`, where it appears in the `--agent-arn` flag. The alternative it gives is a GitHub Actions repository variable named `AWS_ACCOUNT_ID`.